During code review on a bike-share assistant, a teammate leaves a question: the app lets Claude query a remote station-availability server directly from the Messages API, so does the company's zero data retention (ZDR) arrangement with Anthropic extend to those lookups?

It does not. The app uses the MCP connector, the beta feature that connects to remote Model Context Protocol (MCP) servers through the `mcp_servers` parameter, and ZDR arrangements don't cover it. Data exchanged with MCP servers is retained under Anthropic's standard data retention policy. That includes the tool definitions, such as the description of the station-lookup tool, and the execution results, such as the dock counts that come back. The developer's reply to the review comment should name both kinds of data and state that standard retention applies to them.